**Q: New gateway admin here. Can I give our models friendlier names in the Claude Desktop picker, maybe with a short note under each?**

Two optional fields on each model object in your gateway's `/v1/models` response handle this. `display_name` supplies the picker label, but Claude Desktop on third-party (3P) uses it only when it can't derive a label from the model ID itself. `description` places one line of text beneath the label. These fields work only if the app actually reads that response; they do nothing when every `inferenceModels` entry is a full model ID and the app skips the call.